Scrolling through every workload in the cluster by eye, an engineer at a recycling plant tries to spot whether anything from before the restart is still alive behind the weighbridge-report assistant.

A label selector narrows the list. During a certificate authority (CA) replacement on a Helm install of a Claude Enterprise MCP tunnel, list only the gateway pods:

```bash
kubectl -n mcp-tunnel get pods -l app.kubernetes.io/component=gateway
```

Use it after `kubectl -n mcp-tunnel rollout restart deployment/mcp-tunnel`, and continue when the rollout has ended and the output shows no old pod. The commands assume the name `mcp-tunnel`. The same check appears whether you supplied a CA with its key or a server certificate. Once every install serves the new certificate, test the tunnel with a tool call before asking an Owner to revoke the old CA.